To keep an edited conversation going on Claude Opus 5.6, the Messages API can discard thinking blocks whose preceding content changed, where the default is a 400 error from the prefix check. Every remaining request in that conversation needs two changes. One is the beta header `anthropic-beta: thinking-binding-controls-2026-08-01`. The other is a `block_binding` object in `thinking`, shown here beside a `display` value:

```json
{
  "thinking": {
    "type": "adaptive",
    "display": "summarized",
    "block_binding": { "prefix_mismatch_behavior": "drop_block" }
  }
}
```